**Q: We already send the `inline-tools-2026-09-15` beta header. Do I need a second one to attach a plugin's tools partway through a session without losing the cache?**

One is enough. On the Claude API, `tool_addition` and `tool_removal` blocks work behind either `inline-tools-2026-09-15` or `mid-conversation-tool-changes-2026-07-01`. These blocks let a conversation gain or drop tools while keeping the prompt cache, whereas editing the top-level tool definitions invalidates the tools, system and messages caches together. Supported models are Claude Opus 4.8, 5, 5.5 and 5.6; Claude Fable 5, 5.1 and 5.2; Claude Mythos 5, 5.1 and 5.2; Claude Sonnet 5.5 and 5.6; and Claude Haiku 5.5. Claude Sonnet 5 is excluded.